**Plugin marketplaces in Claude Code**

A marketplace is the catalog from which Claude Code fetches a plugin when you install it. Some marketplace names are reserved for Anthropic's own marketplaces, and all the others are third-party. The name of a marketplace doesn't tell you what each plugin listed in it does. For that reason, review a plugin before installing it no matter which marketplace offers it, and that includes plugins from Anthropic's marketplaces.